A team that wants to inspect every role's permissions before setting up an Enterprise Frontier Safeguards (EFS) customer-held Amazon S3 bucket can read the CloudFormation template printed in Anthropic's documentation. Deployment is a different matter and calls for the file supplied by the Claude Console. The printed copy is unfit to deploy because Anthropic's real AWS organization ID is missing from its trust policies, which show the placeholder `o-xxxxxxxxxx` instead.